**How long the gateway waits for a response to start**

With no timeout configured, a Claude apps gateway's wait for an inference response to begin depends on the provider. Upstreams declared with `provider: anthropic` get the default of 120000 milliseconds, while any other provider, such as Amazon Bedrock or Microsoft Foundry, is given as much as one hour. The wait ends when the response headers arrive, and the streaming body that follows has no wall-clock limit. The key for this time-to-first-byte maximum is `upstream_ttfb_ms`, in the `timeouts` block of `gateway.yaml`.